**Q: I'm a fast typist, and I worry that a plugin suggestion will pop up just as I hit Enter and I'll accept it by accident. Does Claude Code guard against that?**

Yes, as of Claude Code 2.1.251. That version changed the timing of plugin/LSP install suggestions and of the auto-mode default offer. They wait until you have either sent or cleared what you're typing.

The reason is the case you describe: the Enter that sends your prompt can't answer them. While text is sitting in your prompt, these suggestions and the offer hold back, and they can appear once you've submitted the text or cleared it.